During fuzz testing of a vinyl record restock notifier, an address containing backslashes gets one hostname from the home-made `split("/")` check and a different one from the browser.

Browsers read `\` as `/` in a web URL. The example URL policy for the browser toolset, in beta in the Claude Python and TypeScript SDKs, therefore swaps them before parsing. Below, `with_scheme` is the URL with `https://` added if it had no scheme.

```python
from urllib.parse import urlsplit

# inside the boolean is_allowed(url)
try:
    parts = urlsplit(with_scheme.replace("\\", "/"))
except ValueError:
    return False
```

A `ValueError` from `urlsplit` counts as a refusal. The TypeScript version calls `URL.parse(withScheme.replaceAll("\\", "/"))`.

That example isn't production grade. A production policy has to parse each URL the way the browser does, and finding the hostname with a plain string split doesn't meet that bar.